**Mixed repositories and accidental resources**

A repository that holds a Python project's conda `environment.yml`, a Kubernetes `deployments/` folder and a Claude Code plugin contains several files that look like Claude Managed Agents resources without being meant as such. Unread files in a freshly cloned repo carry the same risk. They get picked up when the Anthropic CLI's `ant apply` (2.18.0 or later) receives `.` or a directory, because the walk has no depth limit and applies every match. Listing the intended files individually on the command line avoids the problem.